`BetaManagedAgentsAgentToolsetDefaultConfigParams` carries the default configuration of the agent toolset in Claude Managed Agents (beta), and its `.permission_policy(...)` method sets the default permission policy. In the Rust SDK, passing `BetaManagedAgentsPermissionPolicy::auto()` selects the `auto` policy:

```rust
let toolset = BetaManagedAgentsAgentToolset20260401Params::new()
    .default_config(
        BetaManagedAgentsAgentToolsetDefaultConfigParams::new()
            .permission_policy(BetaManagedAgentsPermissionPolicy::auto()),
    );
```

Under `auto`, a tool call can pause until it is approved. The application's loop over the session's event stream answers that pause, either by asking a person or by applying its own rule. When nobody is watching the run, it should deny.